Code that reads `url` and `expires_at` from an enrollment link response finds both fields on Claude Platform on AWS, but the request that produces them differs. Instead of `POST /v1/user_profiles/{id}/action_urls`, AWS users send a bodiless beta request with the header `anthropic-beta: user-profiles-2026-08-18`. From the command line it's `ant beta:user-profiles create-enrollment-url`. TypeScript uses `client.beta.userProfiles.createEnrollmentURL()`, and Python uses `client.beta.user_profiles.create_enrollment_url()`. The endpoint behind them, which yields the end customer's link to Anthropic's Verification Portal, is `POST /v1/user_profiles/{id}/enrollment_url`.